For an agent that seeks guidance but never hands work off, naming an advisor model is not enough in Claude Managed Agents (beta). Delegation and dynamic workflows default to enabled under `multiagent_20261001` (a type unavailable on Amazon Bedrock), so both must be switched off explicitly. In Python:

```python
agent = client.beta.agents.create(
    name="Backend engineer",
    model="claude-sonnet-5",
    system="You implement backend features end to end.",
    multiagent={
        "type": "multiagent_20261001",
        "advisor": {"type": "enabled", "model": "claude-opus-5-6"},
        "subagents": {"type": "disabled"},
        "workflows": {"type": "disabled"},
    },
)
```

Here `claude-sonnet-5` does all the work, and `advisor` gives it `claude-opus-5-6` to consult.